A chess club holds two video sessions at once, one for beginners and one for advanced players, and its volunteer coder Farah hopes to send a single "time is up" signal from the first to the second. She plans to use the command channel, the custom signaling feature between participants in the Zoom Video SDK for Web.

That plan won't work. The Zoom plugin's video-sdk/web skill says the command channel is session-scoped: it does not span different sessions, so the sender and the receiver must both be in the same session. A command from the beginners' session cannot reach the advanced one. To signal the advanced players this way, the sender has to be in their session and call `getCommandClient()` after `client.join()`.